**Q: Large, barely documented design system. Where does the design-system skill in Anthropic's Design plugin suggest starting?**

With an audit. That is the first of three tips in the design-system skill, and the reason given is to know where you are before deciding where to go. The command is `/design-system audit`.

The second tip is to document as you build, because it is easier to document a component while designing it. The third is to prioritize coverage over perfection, which the skill puts as "80% of components documented beats 100% of 10 components." The skill is part of the Design plugin in Anthropic's knowledge-work-plugins GitHub repository.